**Q: I put all my support bot's company info and instructions in Claude's system prompt to keep them separate from the chat. That's best practice, right?**

It's a tempting layout, but Anthropic's guidance for customer support agents recommends a different one. Put the bulk of the prompt content inside the first `User` turn, where it works best. The only exception is role prompting, meaning the text that gives Claude a role, which goes in the system prompt.

For a support bot, keep a short role definition in the system prompt, such as the persona's name, the company and its duties. Move the rest, including company background, product details and example interactions, into the first `User` turn of the conversation.